Values of `ClaudeModel` identify which model a `ClaudeLanguageModel` uses in Claude for Foundation Models, the Swift package (beta) for Apple's Foundation Models framework. There are two ways to get one. A compiled-in constant such as `.opus5_5` is the short route; for an ID that isn't compiled in, construct a `ClaudeModel` and state its capabilities explicitly. Below, `auth` stands for your credential, and `claude-experimental-x` is a placeholder ID.

```swift
ClaudeLanguageModel(name: .opus5_5, auth: auth)

let model = ClaudeModel(
  id: "claude-experimental-x",
  capabilities: .init(samplingParams: false, effortLevels: [.low, .high])
)
ClaudeLanguageModel(name: model, auth: auth)
```